"Plans that schedule 7/7 days fail in week 3" is the reason given for asking law students about rest days in Anthropic's claude-for-legal Law Student plugin, along with the broader view that overly ambitious plans fail. Study methods get a similarly practical treatment: the student chooses among re-reading, drilling, outlining, flashcards, essays and MBE practice, and more of the schedule goes to whichever ones they report they will really use. Both questions are inputs to the `study-plan` skill.